**Claude's role and the user's role in a reserve review**

Claude, in Claude Academy's reserve review workflow, validates the formulas in the reserve workbook and flags the anomalies it finds. Sign-off on the reserves stays with the human user. The workflow's example prompt, which asks for a Q1 review of Personal Auto BI, closes with the line "Show me the flags before I touch anything." That instruction puts the user's review of the flags ahead of any change to the workbook.